**Walk me through the moment after a user presses send, with Inference hooks enabled. Who talks to whom?**

Anthropic calls your organization's AI security server before inference starts. That server is an HTTPS service run by your Claude Enterprise organization or its security vendor. It receives a `POST` carrying the conversation transcript and answers in real time with `allow` or `deny`, within the verdict timeout you configure (5 seconds by default). On `allow`, inference proceeds normally. On `deny`, the model never sees the request and the user gets a blocked-by-policy message.

This happens for each governed request, meaning an inference request behind a user's conversation or session, and needs **Check prompts and tool calls**, which is on by default. With **Check files** on, each upload covered by file checks (beta) also gets a verdict before the file is stored.